**Q: There's an `installed_plugins.set-aside` file next to my Claude Code plugin list. Do I need to merge it back or clean it up?**

Neither. A file named `installed_plugins.set-aside.<date>.<hash>.json` holds copies of install records that sat under keys that aren't valid plugin ids, which no version of Claude Code can use. The note that `claude plugin list` prints about them ends with `Nothing needs doing about these copies.`

Claude Code never reads these copies back, and they age out on the schedule of the `cleanupPeriodDays` setting. Expect the note to keep appearing in `claude plugin list` output for as long as a copy sits beside `installed_plugins.json`; its continued presence simply reflects that the set-aside file is still there.